A freelance Python developer has two clients asking for the same tool: a report of how Claude is set up across their Slack channels. One client, a chain of climbing gyms, is a Claude Enterprise organization. The other, a small tattoo studio, is not.

The tool would be built on the Claude Tag API, and that API is open to Claude Enterprise organizations only, so he can deliver it to the gym chain but not to the studio. It is also in beta, with the beta header `experimental-claude-tag-2026-10-21`. In the Python SDK, its methods are grouped under `client.beta.organization.claude_tag`:

```python
import anthropic

client = anthropic.Anthropic()

channel = client.beta.organization.claude_tag.slack_channels.retrieve(
    "slch_011CZkZmRt4vNq8sHbYw2KdX",
    include_inherited=True,
)
```

The client reads an Enterprise Admin API key from `ANTHROPIC_API_KEY`, and reading settings this way requires only the `read:claude_tag` scope.